**Picking a region and prefix for AWS Secrets Manager**

Before vault secrets from self-hosted Claude Managed Agents can go to AWS Secrets Manager, decide on two values: the AWS region, such as `us-east-1`, and a name prefix reserved for the server, such as `cma-server/prod/`. Changing either one later hides the earlier secrets from the server until the old value returns. Both go in the settings file, in a `secret_store` block marked with `type: aws_secrets_manager`:

```yaml
secret_store:
  type: aws_secrets_manager
  region: us-east-1
  prefix: cma-server/prod/
```